To draw a preview of an unfinished speech, the developer of a wedding-toast and keynote writer tries to decode the string that came back when Claude's long response paused. Nothing readable comes out.

That string is the resumption token of Resumable Messages, the Claude API beta (header `resumption-2026-10-08`) that continues a paused turn in a later request. The token is opaque: its holder can't read the output in it. Its use is to go back to the API with the complete blocks so that Claude continues.

The preview has to come from the response itself. If a response stops inside a block, `content` leaves that block out and can be empty. Unless the stop is a `refusal`, the app can show the unfinished output by reading `incomplete_content` or the block's stream events. An `incomplete_text` item is for display and isn't sent back.